**Rust SDK: my `CallError::Timeout` arm handles slow Claude requests, but what about a timeout halfway through a stream?**

Once a stream has started, its failures come as `StreamError`, so a mid-stream timeout matches `StreamError::Timeout(error)`. Anthropic's Rust SDK pairs the variants like this:

| Failure | Failed call | In mid-stream |
| --- | --- | --- |
| Client timeout (the SDK stopped waiting) | `CallError::Timeout(error)` | `StreamError::Timeout(error)` |
| Connection failure | `CallError::Connection(error)` | `StreamError::Connection(error)` |

A third stream variant, `StreamError::Event(error)`, matches an error event, which is an error that the Claude API sends inside the stream. To tell such events apart, check `error_type()`, since their HTTP status is the stream's 200 or is missing. Both `CallError` and `StreamError` are in the `anthropic` crate's root.